**Q: If I turn off feature-flag fetching in Claude Code, that shuts off telemetry as well, right?**

No, the two are controlled separately. Setting the environment variable `CLAUDE_CODE_DISABLE_FEATURE_FLAGS` to `1` turns off feature-flag fetching, but telemetry event logging stays on unless `DISABLE_TELEMETRY` is also set.

```bash
export CLAUDE_CODE_DISABLE_FEATURE_FLAGS=1
claude
```

Know the side effect before you set it: Remote Control and the other features that need feature-flag fetching become unavailable. If Remote Control is part of your workflow, this variable will take it away. The name `CLAUDE_CODE_DISABLE_FEATURE_FLAGS` requires Claude Code v2.1.319 or later.